On a pitch deck slide, the symbol in front of a line can signal its meaning. Something out of scope or a missing feature gets ×, while an in-scope item or a present feature gets ✓. Rankings and process steps are numbered 1. 2. 3., secondary points under a main bullet take ‣ or –, and general enumeration or commentary takes •. Where a template already has its own conventions, symbol use should be adapted to match them. Anthropic's Pitch Agent plugin sets this out in its pitch-deck skill's `formatting-standards.md`.